**Safety Case and Transcript storage in a Console bucket switch**

**Safety Case and Transcript storage** is the second of two Claude Console settings to review when you switch an Enterprise Frontier Safeguards (EFS, beta) workspace to a new Amazon S3 bucket. The first, **Sealed Safety Data storage**, always gets the new bucket. Update the second as well whenever the workspace uses the old bucket there, and then save. Taking the old bucket off the workspace beforehand is a mistake, because new Sealed Safety Data can then go to Anthropic-managed storage.